A hematology fellow has finished training a model on her single-cell chromatin data and now wants groups of similar cells and a two-dimensional picture of them for lab meeting.

The scvi-tools skill in Anthropic's Bio-Research plugin shows the steps for PeakVI, a deep generative model for single-cell ATAC-seq data that provides a latent representation for clustering. The trained model's latent space is stored in the AnnData object under `X_PeakVI`. Scanpy, imported as `sc`, then finds 15 neighbors using that representation, computes a UMAP, and runs Leiden clustering at resolution 0.5.

```python
adata.obsm["X_PeakVI"] = model.get_latent_representation()

sc.pp.neighbors(adata, use_rep="X_PeakVI", n_neighbors=15)
sc.tl.umap(adata)
sc.tl.leiden(adata, resolution=0.5)

sc.pl.umap(adata, color=['leiden', 'batch'], ncols=2)
```

The argument `use_rep="X_PeakVI"` points the neighbor search at the latent space. The final line plots the UMAP colored by cluster and by batch.